**Accidental edits between receiving a response and sending it back**

Claude's assistant turns can change without anyone meaning to edit them. Blocks get merged, split, or reordered on the way to storage, or a block type the code doesn't recognize disappears, and every later block now has a different history before it. On Claude API models with preserved thinking, like Claude Haiku 5.5, that can invalidate later thinking and lead to a 400 error. The places to check are the serializer and any custom stream parser, which can lose a thinking block that got no text. The SDK's stream helpers retain those blocks.